**What is fixed and what is yours in an EFS storage role**

An IAM role for customer-owned storage on Amazon S3, a feature of Enterprise Frontier Safeguards (EFS, in beta), has three parts: a name, a trust policy and permissions. If you deploy the CloudFormation stack or apply the Terraform file, all the roles already exist and none of the parts needs assembling. With the **Your own tooling** option, you build each role and need to know how much of each part is open to edits.

The name is fixed. It has the form `anthropic-efs-<RoleDigest>-<ending>`, with a 20-character `RoleDigest` specific to the setup and one of seven endings: `ingest`, `read`, `maintenance`, `media-erasure`, `verify`, `transcripts` or `review`. The **Create in AWS** step of the **Connect storage** dialog lists the role ARNs. Create one role per ARN and use the name in it exactly.

The trust policy has one editable field. Copy the whole policy from the CloudFormation template, then set the external ID to the value shown by **Your own tooling**. The remaining conditions stay untouched. They admit only roles in AWS account `804820989669` whose names begin with `anthropic-storage-broker-`, or `anthropic-review-broker-` for the `review` role. They also demand a caller in Anthropic's AWS organization and a source identity from that role's permitted set.

The permissions take substitutions. Copy them from the same template and swap its references for your own values, your region and KMS key ARN among them. Look in `TranscriptsRolePolicy` for the `transcripts` role's permissions and in `ReviewRolePolicy` for those of `review`.